While filling in an internal feature inventory for a tide-and-surf forecasting app, a developer reaches the row for Claude's habit of reasoning after a buoy reading comes back. The columns ask for the feature's name, release status and data-handling eligibility.

The name is interleaved thinking: thinking that happens between tool calls. It is offered on select models, not all of them, and its status is either available or beta depending on the model. On the Claude API's Messages API, for example, Claude Opus 5.6 is available, while Claude Opus 4.5 and Claude Haiku 4.5 are beta and interleave only with the deprecated extended thinking.

For data handling, interleaved thinking is eligible for zero data retention, with restrictions that apply to Covered Models, and it is eligible for HIPAA readiness. The applicable endpoint is `/v1/messages`.